Exactly 100 rows, all of them recent: that is what an airline's internal Claude activity feed shows, although staff have held far more cloud conversations. The developer sends a single request and treats the answer as complete.

He is seeing the first page of the Compliance API's remote session list, `GET /v1/compliance/apps/sessions/remote`. By default (`order_by=created_at`), it sorts newest first, and a response holds at most `limit` results, which is 100 unless set and 500 at most. The response's `next_page` token goes back as the `page` query parameter:

```bash
curl --fail-with-body -sS -G \
  "https://api.anthropic.com/v1/compliance/apps/sessions/remote" \
  -H "x-api-key: $ANTHROPIC_COMPLIANCE_ACCESS_KEY" \
  -H "anthropic-version: 2026-10-21" \
  --data-urlencode "limit=500" \
  --data-urlencode "page=page_AAEfMk93cXpYdGxrZXk"
```

He repeats this until `next_page` is `null`. The endpoint serves Claude Enterprise organizations only, and the Compliance Access Key needs the `read:compliance_user_data` scope.